Marta maintains a help widget for a chain of climbing gyms. Members type everything into one box: class questions, gear advice, complaints about billing. Her single Claude prompt has grown into a long list of "if the user asks about..." clauses, and the answers still feel generic.

What she needs is a routing workflow, a pattern for building applications with Claude. It exists because different types of user requests often need different approaches. The pattern has two stages: the user's input is categorized first, and it is then directed to a specialized processing pipeline, meaning the prompts and steps built for that one kind of request. In Marta's widget, a message about a double charge would be labeled as billing and handed to the billing pipeline, while a question about harness sizes would go to the gear pipeline.